**The `glpat-` credential and where it comes from**

An admin whose Claude Tag account in GitLab is a regular bot user signs in as that user and opens its profile to generate a credential. An admin using a GitLab.com service account takes another path, either the API or the service account settings of the group. Both paths produce a string starting with `glpat-`, which is the GitLab personal access token for Claude's account.